**Models that support mid-conversation tool changes**

Mid-conversation tool changes, the Claude API beta for adding and removing tools between turns without losing the cached prefix, is supported on these models:

- Claude Opus 5, Claude Opus 5.6, Claude Opus 5.5 and Claude Opus 4.8
- Claude Fable 5, Claude Fable 5.1 and Claude Fable 5.2
- Claude Mythos 5, Claude Mythos 5.1 and Claude Mythos 5.2
- Claude Sonnet 5.6 and Claude Sonnet 5.5
- Claude Haiku 5.5

Claude Sonnet 5 is not supported.